`session.thread_status_terminated`, seen on the primary stream of a Claude Managed Agents session (beta), tells a client that a dynamic workflow run's thread is done. It doesn't say whether the thread returned a result, and no event records the thread's result to the workflow. The `idle` status is not a substitute for this signal, because a run's thread whose status is `idle` can still continue.